A landing-page generator built on Claude is being improved round by round. Each round, the developer reruns the original prompt and the new one, and a judge model picks the better page. The win rates from different rounds don't seem to line up.

The cause is the regenerated reference. In a pairwise eval, a judge compares a variant's output with a baseline's, and the win rate is how often the variant is chosen. When hillclimbing, meaning repeatedly trying variants to raise the score, fresh baseline outputs silently change what win rate means between rounds. The fix is to save the baseline's outputs to disk once, for example as `baseline/ref/<id>.html`, and judge every later variant's fresh output against those frozen artifacts. The reference is never regenerated, so round one and round five are measured against the same pages.